The Snagajob plugin for Claude is aimed at three kinds of job seeker, according to its listing in the Claude marketplace. They are people looking for a first job, people looking for a side gig, and people looking for a full-time hourly role. The plugin lets these users find hourly jobs on Snagajob without leaving the chat.